Adding a domain to one Claude API request does not unlock it if the organization has ruled it out. A `400` error listing the entries in conflict comes back when a web tool's `allowed_domains` names a domain the organization blocks. A validation error also results when the entry simply falls outside what the organization allows. Both checks come from the organization-level domain restrictions set in the Claude Console.